**Shutting down every Docker Compose project of a compromised tunnel**

Once an Owner has archived a compromised MCP tunnel in Claude Enterprise, the engineer who runs a Docker Compose install brings the tunnel stack down immediately, working from the deployment directory. Any additional project from that directory has to be stopped as well, by passing its name with `-p`. Both cases use `docker compose down` with `-t 0`; the first line below handles the install, and the second is repeated per extra project:

```bash
docker compose down -t 0
docker compose -p <name> down -t 0
```